Sort an application's API calls into three piles before aiming it at a self-hosted Claude Managed Agents server. Calls to Managed Agents features that the server supports stay on the client that targets it. Messages API calls, along with any other API outside Managed Agents, move to a second SDK client that calls the Claude API or the inference provider. Dreams calls are deleted. Anything from the second or third pile that still reaches your server comes back as a `404` error.